# How the two MCP elicitation flows compare

In the Model Context Protocol (MCP), specification 2026-07-28, elicitation lets a server pause a client request to ask the user for something. Form mode gathers structured data through the client, and URL mode sends the user to an external URL. Both rest on the same pattern of a request followed by a retry.

The shared part concerns where messages travel. A server puts its `elicitation/create` request in `InputRequiredResult.inputRequests`. The client's result is carried by the retried request, in `inputResponses`. This holds for either mode.

Form mode finishes in two round trips. A client calls `tools/call` with id 1, and a server lacking information answers with an `InputRequiredResult` containing a form mode `elicitation/create`. The client shows elicitation UI, collects the user's input, and repeats `tools/call` as id 2 with the response attached. The server then returns the result.

URL mode adds a browser and a value named `requestState`, in which the server encodes the URL info. The server returns it with the URL mode `elicitation/create`. After the user consents, the client opens the URL in the browser and repeats `tools/call` under a new id, sending the accept response and the `requestState`. The server recovers the URL info from that value. It may hold the request until it is fulfilled, or answer with a further `InputRequiredResult`. The result arrives after the browser interaction is complete.

The flows differ in what the retry brings. A form mode retry contains the user's data. A URL mode retry does not, so the server works out whether the out-of-band step has finished from the echoed `requestState` or its own stored state, then sends either the final result or another `InputRequiredResult`.